With an agent and an environment already created, a Go program brings them together in a Claude Managed Agents session. The agent reference goes in `Agent`, `environment.ID` goes in `EnvironmentID`, and a `Title` and `AsyncTools` can ride along as in Anthropic's minimal example. These fields form `anthropic.BetaSessionNewParams`, the input to `client.Beta.Sessions.New`.

```go
params := anthropic.BetaSessionNewParams{
    Agent:         anthropic.BetaSessionNewParamsAgentUnion{OfString: anthropic.String(agent.ID)},
    EnvironmentID: environment.ID,
    Title:         anthropic.String("Nightly lint"),
    AsyncTools: anthropic.BetaManagedAgentsSessionAsyncToolsParamsUnion{
        OfEnabled: &anthropic.BetaManagedAgentsSessionAsyncToolsEnabledParams{},
    },
}
session, err := client.Beta.Sessions.New(ctx, params)
```